**Question:** I moved a script over to the Security posture endpoint of the Claude Compliance API and got `anthropic-version: header is required`. I hadn't seen that message before. What does it want from me?

**Answer:** Your request has no `anthropic-version` header. The Compliance API reports this as a 400 with the error type `invalid_request_error`. You haven't seen it before because only some endpoints return this particular message, and the Security posture endpoint is one of them. Don't add the header for that one call alone. Set `anthropic-version` to an available API version on every Compliance API request, for example in the shared code that builds your headers, and then resend. Retrying the request unchanged won't help.